To record that the operations file is done and final concatenation is still pending, Claude changes these fields during Step 4 of the clinical-trial-protocol skill:

```json
"protocol_status": "sections_complete",
"step_4_status": "completed"
```

It also appends sections 9, 10, 11 and 12 to `sections_completed` and refreshes the notes. A new `waypoint_files` object tracks the protocol's section files, mapping foundation to `02_protocol_foundation.md`, intervention to `03_protocol_intervention.md` and operations to `04_protocol_operations.md`. In Anthropic's anthropics/healthcare repository, the file that receives these edits is `waypoints/02_protocol_metadata.json`.